Most insurance claims may be routine while a few need real judgment, and agent workloads in general tend to vary in difficulty this way. Running all of them on a single Claude model tier forces a bad trade: too much spend on the simple tasks or too little capability for the difficult ones. Builders on the Claude API can either let an inexpensive model consult a stronger one or split the job among models by piece. These two model routing patterns are the advisor tool, a beta feature, and task decomposition.